A subtitling studio's translation tool adjusts its Claude API request scene by scene: more reasoning for wordplay, quicker output for credits, a different response schema for exports. The film transcript never changes, so the developer assumed it would stay cached.

Claude's prompt cache is sensitive to more than the conversation text. Changes that invalidate it include:

- a change to `effort`
- a change to the thinking configuration
- a change to the `speed` setting
- an edited system prompt
- an edited tool definition

Switching the structured outputs format invalidates the cache for that conversation too. After an invalidation, the affected part of the prefix is written again instead of read.

The tool should hold these settings steady through a conversation where it can. For effort, per-message effort (in beta) keeps the cache, and mid-conversation system messages do so for new instructions; model support for each needs checking.